The egress gateway listener on a self-hosted Claude Managed Agents server (port 8410 by default) speaks plain HTTP, and its answers carry stored credential values. Only the egress gateway, the optional proxy between your sandboxes and the internet, should be able to reach it. The Compose stack and the server Helm chart already let only the gateway through. If you run the server any other way, apply the same restriction yourself.